**Using models on Bedrock that postdate the server's release**

Agents can use a model newer than their self-hosted Claude Managed Agents server's release because, on Amazon Bedrock, the server reads Bedrock's model lists. For that, the AWS identity that the server signs with needs two list permissions on resource `*`: `bedrock:ListFoundationModels` and `bedrock:ListInferenceProfiles`. An operator who wants the server to skip reading the lists sets `inference.list_models` to `false`.